The `review-pr-ci` command in the anthropics/claude-cookbooks repository defines three review outcomes, each paired with a flag for `gh pr review`. APPROVE (`--approve`) applies when the code looks good and no significant issues were found. REQUEST_CHANGES (`--request-changes`) is for critical issues that must be fixed before merging. COMMENT (`--comment`) covers suggestions or minor issues that don't block merging. Claude picks among them based on the code review findings.